After a long afternoon brainstorming a wedding toast aloud with Claude, Tom asks one more question and hears nothing back. When Claude stops responding in voice mode, the feature for spoken two-way conversations, there are three things to look at. The first is usage: voice conversations count toward the regular usage limits of a subscription plan, so Tom should check whether he has reached his. If he hasn't, he can leave voice mode and enter it again by tapping the sound wave symbol. He should also make sure his internet connection is stable. Because Tom had been talking for hours, the usage limit is a sensible place for him to start before trying the other two steps.